A startup founder suspects that a wallet total in his crypto books is off, and he doesn't know which command to run. With the TRES Finance plugin for Claude Code, he can state the request in ordinary language. The plugin's `tres-asset-balance-validation` skill is meant to trigger when a user asks to validate, verify, cross-check or audit TRES balances against on-chain data or DeBank. It is also meant to trigger when a user asks whether their balances are correct or wants to see discrepancies.

The skill gives these example phrases: "Validate my balances", "Check my wallets against DeBank", "Are my TRES balances correct?" and "Show me any discrepancies between TRES and on-chain data". Once running, it validates EVM-compatible wallets only and produces a discrepancy report.